**Q: How does Anthropic's agent risk framework look at what an agent is allowed to do?**

The second of Anthropic's four risk questions covers this: "What actions can it take, and on whose behalf?" Deputy CISO Jason Clinton, writing in his CISO's guide to agentic AI, treats read-only access as a different concern from read/write access. He notes that tool calls, code execution and network egress each "widen the aperture," meaning each one enlarges what the agent can reach or affect. The second half of the question concerns identity. Every action happens under some identity, Clinton says, and the reviewer needs to know whose it is.